**I've been through the `load_` tools for Ramp in the Claude marketplace, such as `load_cards` and `load_vendors`. What else does the listing name that doesn't follow that pattern?**

Five tools on the Ramp listing in the Claude marketplace lack the `load_` prefix:

```
execute_query
clear_table
get_ramp_categories
submit_feedback
get_current_user
```

Two of them, `get_ramp_categories` and `get_current_user`, start with `get_`, while `execute_query`, `clear_table` and `submit_feedback` each start with a different word. On the page, `execute_query` and `clear_table` open the list, ahead of the `load_` tools, and the other three close it. Added to the twelve `load_` tools, these five bring the Ramp listing's total to 17.